What a thread hands back to its dynamic workflow isn't recorded in any Claude Managed Agents (beta) event. A client tracking the run can learn only that the thread is done, without learning whether a result came back. An `idle` status is too early for that conclusion, since a run's thread in that state may pick up again. The event to wait for on the primary stream is `session.thread_status_terminated`.